A Net Debt figure in parentheses is negative and signals a net cash position, and a figure such as 2.5x is a leverage multiple written to 1 decimal with its "x" suffix. Percentages among the credit figures likewise take 1 decimal and a "%" suffix. All of them sit under a bold "CREDIT METRICS" header, with a thin separator border drawn above. These display rules come from the 3-statement-model skill in the model-builder plugin of Anthropic's GitHub repository anthropics/financial-services.